# Five wrong assumptions about the self-hosted Claude Managed Agents Compose stack

Developers evaluating self-hosted Claude Managed Agents with Docker Compose can easily start from beliefs that don't hold. Here are five, each with its correction.

**"If it runs well, we can promote it to production."** The Compose stack is a development setup and serves plain HTTP. For production, Anthropic recommends the two Helm charts from the release, deployed on Kubernetes.

**"Nobody else can reach the port."** By default the stack publishes port 8400 on the Docker host's loopback address, `127.0.0.1`, and nowhere else. Under some Docker Engine releases before 28.3.3, however, the port is also reachable from machines on the host's local network.

**"Containers make any machine a safe choice."** Agent tools run in containers on the Docker host itself. The host should be a machine with nothing on it that needs protecting.

**"It needs a large x86 server."** Either x86-64 or Arm works, and the expected minimum is two CPUs. Hosts below that minimum need one extra setting: when creating `.env`, the file that holds the stack's secrets, set `CMA_SANDBOX_CPUS` to the number of CPUs the host has. For a single-CPU host, the line is:

```text
CMA_SANDBOX_CPUS=1
```

**"The downloaded archive is enough to start offline."** The first start requires network access. Its build pulls from three places: GitHub releases, the Alpine package repositories and Docker Hub. A host cut off from them lacks a prerequisite for that first start.